An inherited script at a shipping-insurance brokerage on Claude Enterprise calls `/v1/organizations/analytics/user_cost_report`. The new maintainer hopes this older-looking endpoint reaches further back, or updates faster, than the beta Usage and Cost Analytics endpoints `/usage` and `/cost` on the same path.

It does neither. `user_cost_report` is one of four legacy Claude Enterprise reports under `/v1/organizations/analytics/`, along with `usage_report`, `cost_report` and `user_usage_report`. All four have the limits of the newer endpoints: nothing before 2026-01-01, nothing older than 456 days, and a data delay of 4 to 24 hours. They offer no advantage for same-day figures or for 2025 history.

The names invite confusion with the legacy Admin API reports, `GET /v1/organizations/usage_report/messages` and `GET /v1/organizations/cost_report`. Those are different endpoints without the `analytics/` segment, and it is those that have no date floor.